The `catalyst-calendar` skill, from the equity-research plugin in Anthropic's anthropics/financial-services repository, opens by having Claude define the coverage universe. Four things are settled in this first step: the list of companies to track, given as tickers or names; the sector or industry focus; whether macro events such as Fed meetings, economic data and regulatory deadlines are included; and the time horizon, which can be the next 2 weeks, month or quarter.